**Four columns squeezed into half a window**

Dana's warehouse inventory viewer switches to a four-column layout whenever the display mode is `fullscreen`. A tester on desktop reports that the columns are crushed when the viewer opens next to the chat.

The viewer is an MCP App, an interactive interface inside Claude's conversation, and the tester opened it in the side panel, which keeps an app beside the conversation on web and desktop in the organizations and conversations where it's available. An app in the side panel reads the `fullscreen` display mode, exactly as it does in full screen. The mode alone therefore can't tell Dana how much room she has: the panel starts at about half the chat area's width and can shrink to about 320px.

The fix is to lay out by the container's size rather than by the mode. Container queries let the column count follow the available width.